A game studio shares one Claude Platform on AWS organization among several titles, each in its own workspace. A contractor writing character dialogue tools for one title asks for permission to set up a telemetry export for that project alone.

The studio should weigh the request against the reach of a telemetry destination, the object under `/v1/organizations/telemetry_destinations` that exports telemetry. One destination can export telemetry from every workspace in the organization, in every region. The IAM actions that create or change one, `aws-external-anthropic:CreateAccountTelemetryDestination` and `aws-external-anthropic:UpdateAccountTelemetryDestination`, are account-scoped, so a workspace ARN has no effect on them.

Both actions belong only with principals trusted with all of that telemetry. An administrator with that trust can create the destination, and the contractor's policy omits both actions.